**Q: I created `C:\Program Files\ClaudeCode\managed-settings.json` and now our Claude Desktop users can't open WSL sessions. What happened, and will my key cover WSL once it's fixed?**

Creating Claude Code's `managed-settings.json` on a Windows device where users run Windows Subsystem for Linux (WSL) sessions blocks those sessions until you allow them. To allow them in Claude Desktop on third-party (3P), set Claude Desktop's `disableWslSessions`, an app-behavior key, to `false` in machine policy (`HKLM`). As for your key: by default the Windows file doesn't apply inside WSL, so the key you added doesn't apply to the WSL sessions you allow. Claude Code's managed settings file inside a WSL distribution is `/etc/claude-code/managed-settings.json`.